**Microsoft Foundry and an unavailable default model**

Microsoft Foundry has two possible outcomes when Claude Code's default model is unavailable: Claude Code switches to an older model, or the request fails. The default in question is the built-in model ID that aliases such as `opus` and `sonnet` resolve to when versions haven't been pinned, and it may not yet be enabled in a user's account.